Whether you still need the settings page decides how to stop Inference hooks in a Claude Enterprise organization. If you want checks by your AI security server (the endpoint that returns allow or deny verdicts) paused while the page stays reachable, switch off **Enforce verdicts** there. If losing access to those settings is acceptable until the feature is re-allowed, switch off **Allow for your organization** under **Data and privacy** in claude.ai, which halts all checks too. Your signing secret, custom headers and endpoint configuration survive in both cases.